`ContextManagement` in C# and Go, `contextManagement` in Java and PHP, and `context_management` elsewhere name a request field that the Claude SDK tool runner omits when it assembles an on-demand compaction request from its own parameters. On-demand compaction is the beta (`compact-2026-09-04`) that summarizes a conversation when your application asks, and the API doesn't allow it on the same request as that field. One case the omission doesn't solve: while the field contains a compaction edit, the runner can't compact on demand. Give each runner one kind of compaction only.